**When the keyless Console sign-in is no longer offered**

If Claude Code has stopped presenting the keyless Console sign-in, one possible reason is an organization UUID in a settings file that covers the session. The file doesn't have to be managed: an entry in `~/.claude/settings.json`, `.claude/settings.json`, or `.claude/settings.local.json` removes the option as well, for the sessions governed by that file. The key to look for is `forceLoginOrgUUID`, which lists the Anthropic organizations for login.